Go code that already builds an `anthropic.MessageNewParams` for Claude can't place that value in a batch request's `Params` field. The Message Batches API support in the Anthropic Go SDK expects a different struct there. Familiar fields such as `Model`, `MaxTokens` and `Messages` are still present, since most fields match, but the type to construct is `anthropic.MessageBatchNewParamsRequestParams`.

```go
params := anthropic.MessageBatchNewParamsRequestParams{
    Model:     "claude-opus-5-6",
    MaxTokens: 16000,
    Messages: []anthropic.MessageParam{
        anthropic.NewUserMessage(anthropic.NewTextBlock("Explain tides briefly")),
    },
}
request := anthropic.MessageBatchNewParamsRequest{CustomID: "request-1", Params: params}
```